**Someone on my team said Claude Platform has a beta where prompts to Claude Fable 5.2 aren't kept by Anthropic. Which feature is that?**

That is Enterprise Frontier Safeguards (EFS), currently in beta. EFS gives eligible organizations Zero Data Retention (ZDR) when they use Claude's most capable models, and Claude Fable 5.2 is one example of those models. Anthropic does not retain the prompts you send or the responses you receive. What gets stored is Sealed Safety Data (prompts, responses, and model reasoning, encrypted in Anthropic's format), and it goes into a bucket that your organization owns. Two conditions matter from the start: your organization has to be eligible, and it has to supply its own bucket.